# Case study: a Ruby media pipeline upgrades to SDK 1.67.0

A team runs a pipeline in which Claude produces charts with the code execution tool, guided by Skills, and the app fetches the results through the Files API on the Claude API. The team upgraded to Ruby SDK 1.67.0, released on August 27, 2026 along with Python 1.2.0, TypeScript 0.122.0, Go 1.68.0, Java 2.59.0, and C# 12.44.0.

**Two parsers, two outcomes.** Calls through `client.beta.files` and `client.beta.skills` began returning the shapes of `client.files` and `client.skills`, because these SDK versions no longer send `files-api-2025-04-14` or `skills-2025-10-02`. One legacy module set `files-api-2025-04-14` by hand and continued to receive the beta shapes. The team removed the header and kept a single parser.

**Skills code.** References to `BetaSkill`, the container Skill reference in beta Messages, became `BetaContainerSkill`. A maintenance task calling `client.beta.skills.delete()` was put behind a confirmation prompt, since the call now deletes a Skill and all of its versions together.

**Marked output.** A designer asked about provenance. As announced on September 1, 2026, supported image, video, and audio files made through the code execution tool carry C2PA Content Credentials when retrieved through the Files API on the Claude API. Text generated by Claude Fable 5.1 and Claude Mythos 5.1 carries Anthropic's text watermark. The pipeline's requests and response handling needed no edits for either.

**One key for two workspaces.** The pipeline runs in staging and production workspaces. Personal keys and service account keys, added to the Claude Console on August 27, 2026, can be scoped to one workspace or to the organization. The team chose an organization-scoped service account key, which works on admin endpoints and in any workspace where its account is a member and can use the API. Such keys also make per-account usage easier for admins to track and confirm as legitimate.